Results that match the way a team builds and ships are the goal when a customer supplies its own business and repository context to a security review. Rubrik Code Guardian, the Claude-powered AI code security service listed on the Claude Marketplace, offers this through a feature it calls context-aware review, which takes that team-specific context and applies it to the analysis.